**Q: I'm about to show finance a Zoom Video SDK forecast built on the Zoom plugin's cost calculator. I suspect those per-minute prices are placeholders. Am I right?**

Yes. The minutes-calculation guide in the partner-built Zoom plugin (anthropics/knowledge-work-plugins) labels its `PRICING_TIERS` rates as an example, and the code comment tells you to check current Zoom pricing.

```javascript
// Pricing tiers (example - check current Zoom pricing)
const PRICING_TIERS = [
  { upTo: 10000, pricePerMinute: 0.0050 },
  { upTo: 50000, pricePerMinute: 0.0040 },
  { upTo: 100000, pricePerMinute: 0.0030 },
  { upTo: Infinity, pricePerMinute: 0.0025 }
];
```

Each tier has an upper limit in minutes, `upTo`, and a rate, `pricePerMinute`. The final tier sets `upTo: Infinity`, so it covers every minute left over after the earlier tiers.